**Microsoft and Twitter targeted marketing cookies, by domain**

Anthropic's Marketing category, which its Services do not require, includes cookies on several domains. On claude.ai and claude.com, Microsoft has a 1-day cookie called `_uetsid`, a 90-day one called `_uetmsclkid` and a 390-day one called `_uetvid`. Its 390-day cookie on bing.com is `MUID`. On .t.co, Twitter's 400-day cookies are `muc_ads` and `muc`. The 348-day group on .twitter.com consists of `personalization_id`, `guest_id_marketing`, `guest_id_ads` and `guest_id`.